**`gen_ai.tool.call.id`**

`gen_ai.tool.call.id` is a string attribute on the OpenTelemetry tool spans from the Claude API and the Anthropic SDK. It identifies where the tool use was requested, and its origin depends on the product.

- **Messages API:** the value is the `id` of the block in which the model asked to use the tool. That block is a `tool_use`, `server_tool_use` or `mcp_tool_use` block.
- **Managed Agents:** the value is the ID of the event in which the agent asked to use the tool. That event is an `agent.tool_use`, `agent.mcp_tool_use` or `agent.custom_tool_use` event.